OpenTelemetry spans cover only part of the activity in a Claude Managed Agents session with async tools. A script, which makes calls during such a session, has no span of its own. The same is true of any call that has no event. By contrast, a call that the API runs is given a span, placed as a child of the turn span in which it runs. These rules belong to the Managed Agents beta, whose header is `managed-agents-2026-04-01`.